**Troubleshooting: a model isn't available on Claude Models on Google Cloud (Google managed)**

**Symptom.** You cannot call a particular Claude model through the offering that Google operates on Agent Platform. Work through the checks below.

**Is the ID exact?** Compare it character by character. Claude Fable 5.2, 5.1 and 5 are `claude-fable-5-2`, `claude-fable-5-1` and `claude-fable-5`. Claude Mythos 5.2, 5.1 and 5 are `claude-mythos-5-2`, `claude-mythos-5-1` and `claude-mythos-5`. None of these six has a date attached.

**Is access to the model restricted?** The three numbered Mythos models are in limited availability. Claude Mythos Preview is a research preview that this offering provides to invited customers, and Anthropic's Project Glasswing page has more information about it.

**Does your region carry it?** Regions do not all offer the same Claude models. Open Model Garden and search for "Claude", or consult Google Cloud's "Anthropic Claude models on Agent Platform" page, to see a region's selection.

**Is the endpoint type suitable?** An endpoint pinned to a single region, such as `"europe-west1"`, serves nothing newer than Claude Sonnet 4.6. Newer models need the global endpoint (`"global"`) or a multi-region one (`"us"` or `"eu"`).

**Has the retirement date passed?** Do not rely on the Claude API schedule for this answer. Google sets lifecycle dates for the models it serves here, and the two calendars may not match. The current retirement date for a model appears on the same "Anthropic Claude models on Agent Platform" page from Google Cloud.